A human resources director at a Japanese service company cannot fill open positions, and customer inquiries arrive at hours when no one is on shift. She wants to hear how an experienced local technology firm thinks AI fits this problem.

Takahiko Inaba, Head of AI at Nomura Research Institute (NRI), addressed it in Anthropic's case study on NRI. He said: "Generative AI can automate routine tasks, enhance productivity of existing workers, and provide 24/7 customer service capabilities—directly supplementing Japan's workforce needs amid the country's growing workforce shortage." NRI has researched and developed natural language processing technologies, software that works with human language, in Japan for over 20 years for customer-facing services. The firm sees AI as a critical solution for businesses across sectors as the country faces a labor shortage.